# The Earnings Reviewer template in Anthropic's financial-services repository

Anthropic's `anthropics/financial-services` repository on GitHub contains an agent called the Earnings Reviewer, identified by the slug `earnings-reviewer`. It works in three steps. The agent starts from an earnings call and the related filings, updates a financial model, and then drafts a note.

## Two surfaces, one source

Agents in this repository ship in two forms: a Cowork plugin that analysts install, and a Claude Managed Agent template that a platform team deploys behind its own workflow engine. For the Earnings Reviewer, the second form lives in `managed-agent-cookbooks/earnings-reviewer`. That directory is the Managed Agent cookbook for `POST /v1/agents`, and it draws on the same source as the `earnings-reviewer` Cowork plugin.

## How trust is divided

The template regards earnings transcripts and press releases as untrusted input. It uses three-tier isolation, in which each tier has its own set of tools and connectors:

1. `transcript-reader`
2. `model-updater` / Orchestrator
3. `note-writer`

## What a run leaves behind

Both deliverables come from the last of these tiers, `note-writer`. It produces two files, each named after the ticker under review:

```
./out/note-<ticker>.docx
./out/model-<ticker>.xlsx
```

The `.docx` file is the note, and the `.xlsx` file is the updated model. These correspond to the last two steps of the pipeline, the model update and the note draft.